**Exposing the provider's own format to Claude Code**

Exposing the provider's format means that an LLM gateway offers Claude Code clients the same API format its upstream uses, in place of the Anthropic Messages format. The option applies when the upstream is Amazon Bedrock or Google Cloud's Agent Platform (formerly Vertex AI). Claude Code sends only the capabilities those providers accept when it speaks their format, so the gateway operator avoids the work of bridging one format to another.